Basic Music is a plugin in the Claude plugin marketplace on claude.com. Its maker is given as system operator, and it carries the "Anthropic verified" label. According to its listing, the plugin covers six things: chord shapes, easier chords with a capo, tunings, strums, a metronome and songs to play. The marketplace page for Basic Music is at https://claude.com/marketplace/plugins/basic-music.